Task 3 of the initiating-coverage skill, in Anthropic's financial-services repository, outputs a valuation analysis of 4-6 pages together with Excel tabs. The contents are a discounted cash flow (DCF) analysis with sensitivity tables, 5-10 comparable companies with a statistical summary, precedent transactions if applicable, and a valuation football field, which sets valuation ranges side by side. The analysis also states a price target, a BUY/HOLD/SELL recommendation, the upside as a percentage and 3-5 key catalysts. The repository's README says its outputs are drafts staged for human sign-off and are not investment advice.